**Answers wrapped in chatter**

A cloud engineer named Tobias wants to type a request such as "match valid S3 bucket names" and paste Claude's reply straight into his editor. He is tired of deleting an introduction above the code and a paragraph of commentary below it.

The Claude Academy course "Claude with Amazon Bedrock" uses this very goal as its example for teaching prompt evaluation. Its prompt takes a user's task description and returns one of three AWS-specific outputs:

- Python code
- a JSON configuration
- a regular expression

The key requirement is that the response holds the requested code and nothing else, with no headers, footers, or explanations. If Tobias writes down that same goal, he has a clear target, and the course's workflow continues from there by generating test data to feed into the prompt.